**Request ID: the identifier to send to support about Resumable Messages**

For Resumable Messages on the Claude API, a response's request ID is what support needs when that response is unexpected. Resumable Messages is a beta feature, enabled with the beta header `resumption-2026-10-08`, that continues an unfinished turn by means of a resumption token. Reporting is meant for behavior that looks wrong. Known failures have their own fixes. For example, a resuming request that fails with a 429 error, a 5xx error or a stream `error` event is sent again with the same token.